In a podcast editing app, the `transcribe` tool takes several minutes. The developer answers the call from `claude-opus-5-6` at once with a plain tool result reading "Still processing, more soon," and plans to send the transcript under the same call ID afterward.

That plan fails on the Claude Messages API. A call's first result with no `status` is a final result, whatever its `content` says, so the call accepts no late results. Async tools are the feature for answering now and delivering later, and of the three `status` values (`running`, `completed`, `failed`), only `running` makes a call async.

```json
{
  "type": "tool_result",
  "tool_use_id": "toolu_01",
  "status": "running",
  "content": "Transcription job tr-88 is still running."
}
```

The transcript then goes in a later `tool_result` with the same `tool_use_id`. The request's `tools` must also declare the wait tool, `{ "type": "wait_20261101", "name": "wait" }`. No extra beta header is needed.